"Eight trends defining how software gets built in 2026" is an article that Anthropic published on January 21, 2026. It introduced the company's 2026 Agentic Coding Trends Report, a document about agentic coding, meaning software development in which AI coding agents write code. The report identified eight trends that Anthropic predicted would define agentic coding during 2026. The article was filed under the category Insights and tagged with the product Claude Code.